A volunteer at a food bank has written the functions for a chat bot, but nothing yet starts the program or accepts Zoom's requests. The missing file is `server.js` in the Zoom Team Chat chatbot example, found in the Zoom plugin of `anthropics/knowledge-work-plugins`.

It begins with `require('dotenv').config()`, which loads the credentials in the `.env` file. It creates an Express app, adds middleware for JSON and URL-encoded request bodies, serves a status message at `GET /`, and sends `POST /webhook` to the webhook handler. The port is `process.env.PORT`, or 4000 when that is unset.

```javascript
require('dotenv').config();
const express = require('express');
const { handleWebhook } = require('./routes/webhook');

const app = express();
const PORT = process.env.PORT || 4000;

app.use(express.json());
app.use(express.urlencoded({ extended: true }));

app.get('/', (req, res) => {
  res.json({ message: 'Zoom Team Chat Bot is running!' });
});

app.post('/webhook', handleWebhook);

app.listen(PORT, () => {
  console.log(`Server running on port ${PORT}`);
});
```